**A command that didn't run with Auto switched off**

A data analyst keeps the Claude tab of Claude Desktop in Manual mode. Her company connects through a gateway. One afternoon a shell command is flagged and doesn't run, and she asks her administrator why a check happened with Auto mode off.

For third-party (3P) deployments, Claude Desktop v19.28495.1 (2026-12-15) changed Manual mode in the Claude tab on a gateway or an Anthropic API key. The provider can now check shell commands even with Auto mode off, and flagged ones don't run. Requests include details such as folder paths and a user name.

The administrator leaves the configuration alone, because her messages are going through. `inferenceGatewayAutoModeServerChecks` should be turned off, followed by a restart, only if messages fail on a gateway.